**`web_fetch.url_sources.server_tool_results`**

`server_tool_results` belongs to the read-only schema of `anthropic_beta_agent`, the Anthropic Terraform provider's data source for a Managed Agents agent. (The provider is in public beta.) It covers two tools, web_search and web_fetch, and reports which of their results contribute URLs that the agent's web_fetch tool may fetch. When it is not set, its value is null, which allows the results of both tools.

```
tools.agent_toolset_20260401.configs.web_fetch.url_sources.server_tool_results
```